**Newcomer here: what is a `ClaudeServerToolActivity`, and what's inside one?**

It is the record of a single call to a server tool, meaning web search, web fetch or code execution run on Anthropic's infrastructure. The type comes from Claude for Foundation Models, a Swift package in beta for Apple's OS 27 betas. Its `content` describes the call. For a web search, that covers the `query` and, after they arrive, the search results. `session.transcript.claudeServerToolActivities` gives you every such call in the conversation, and pattern matching picks out the searches:

```swift
for activity in session.transcript.claudeServerToolActivities {
  if case .webSearch(let search) = activity.content {
    print("Searched for \(search.query)")
  }
}
```